**Planning maintenance: what work does a model retirement create for us?**

*I'm budgeting next quarter's upkeep for our Claude Managed Agents setup. Can I count model retirements as zero effort on our side?*

No, budget time for them. Claude Managed Agents (in beta) leaves every agent on the model you gave it and never moves it to a newer one. Look up the retirement date on the Model deprecations page, then migrate everything that uses the model before that day:

- agents that run on it
- agents whose advisor (a second model the agent consults) uses it
- agents that another agent lists
- existing sessions, which must be replaced with new ones because a session can't change its model
- scheduled deployments, which must be moved to the new agent version

Anything you miss starts failing once the model is retired.